Auto-complete and deprecation warnings are the reasons to avoid raw strings when choosing a Claude model in the Anthropic Java SDK. Passing a string through `Model.of(...)` or a builder's `String` overload mainly serves as a stopgap for values that are undocumented or missing from the installed SDK version. Whenever the SDK already defines the value, use its typed constant, for example `Model.CLAUDE_OPUS_5`:

```java
MessageCreateParams params = MessageCreateParams.builder()
    .model(Model.CLAUDE_OPUS_5)
    .maxTokens(1024L)
    .addUserMessage("Hello, Claude")
    .build();
```